To get proof of acceptance to a second person, a Claude Platform on AWS administrator can add one extra email address before accepting Anthropic's Business Associate Agreement (BAA). It must share the domain of the account setup address, which is where Anthropic emails the record, and the option is unavailable when that address is with a public email provider. The email might never arrive if a workspace has a customer-managed encryption key; the fallback after accepting is downloading the BAA from the Claude Console's **HIPAA compliance** card.